**Q: First week with the Claude API. I got a `server_tool_use` block named `advisor` with no result after it. Did the advisor crash, and should I throw the response away?**

Nothing crashed. Look at `stop_reason`. With the advisor tool (type `advisor_20260301`, beta), the executor model that does the task can request guidance from a stronger advisor model, and a response can end while that call is still dangling.

When no client `tool_use` block in the same turn is waiting for a result from you, the response ends with `stop_reason: "pause_turn"` and a `server_tool_use` block that has no result yet. The advisor runs once you resume the turn. If the executor had also called one of your own tools in that turn, `stop_reason` would be `"tool_use"` instead.